# Runbook: new self-supplied CA for a Docker Compose MCP tunnel

**Scope:** a Claude Enterprise MCP tunnel on Docker Compose where you supplied a certificate authority (CA) and its key. Record the old CA fingerprint before starting.

**Create.** Work in a new, empty directory. The result is a secp384r1 key and a CA certificate valid for 1825 days.

```bash
(umask 077; openssl req -x509 -newkey ec -pkeyopt ec_paramgen_curve:secp384r1 \
  -pkeyopt ec_param_enc:named_curve -nodes -sha384 -days 1825 -keyout ca.key -out ca.crt \
  -config <(printf '%s\n' '[req]' prompt=no distinguished_name=dn x509_extensions=ca \
    '[dn]' 'CN=MCP Tunnel CA' '[ca]' basicConstraints=critical,CA:TRUE,pathlen:0 \
    keyUsage=critical,keyCertSign,cRLSign subjectKeyIdentifier=hash))
```

Add this CA to the tunnel with an Owner.

**Back up once.** The next command overwrites the old files in `data/own-ca/`. Before its first run only, store the old `ca.crt` (`sudo cat data/own-ca/ca.crt`) in your secrets manager with the old `ca.key`. Both are needed to go back, so keep them until the old CA is revoked.

**Issue.** Run this in the deployment directory, on the first host if you added hosts. `/path/to` is the new CA's directory.

```bash
sudo install -m 0400 -o 65532 -g 65532 /path/to/ca.crt /path/to/ca.key data/own-ca/ &&
  docker compose run --rm -T setup
```

**Verify.** On the same host, change to the directory with the new `ca.crt`. `/path/to/mcp-tunnel` is the deployment directory.

```bash
sudo cat /path/to/mcp-tunnel/data/tls.crt | openssl verify -no-CApath -no-CAstore -CAfile ca.crt
```

If `OK` doesn't appear, revoke nothing, correct any setup error and issue again.

**Confirm the reload.** From the deployment directory, repeat `docker compose logs --since 1h mcp-proxy` until `TLS certificate reloaded` appears with a time after setup ran. After 2 minutes without it, create the proxy and tunnel client containers again. Copy the new certificate to each added host.